**Test plan: verifying an injected instruction end to end**

This plan covers an integration with the Claude Messages API on `claude-opus-5-6` that adds mid-conversation system messages, which are `role: "system"` entries in `messages`. The fixture is a code review chat whose team adopts a strict typing policy partway through:

```json
{
  "role": "system",
  "content": "From now on, every suggestion must include explicit type annotations."
}
```

**Test 1, content forms.** Send the rule once as a plain string and once as content blocks, since `content` accepts both. Treat any message with `text`, `tool_addition` or `tool_removal` blocks as carrying content, which subjects it to strict placement.

**Test 2, valid positions.** Put the rule directly after a `user` turn as the last entry, and expect success. Repeat with an `assistant` turn directly behind it. An `assistant` turn that ends in a server tool result is also a valid predecessor.

**Test 3, invalid positions.** Place the rule after an ordinary `assistant` text turn, and then between two `user` turns. Expect a 400 error in both cases, because the first has the wrong turn before it and the second has the wrong turn after it.

**Test 4, history is untouched.** Compare the earlier turns before and after the append, and require them to be byte-identical. With prompt caching enabled through `cache_control`, that match lets the request read the previously cached prefix.

**Test 5, cache counters.** Use a long fixture for this check. A conversation below the minimum cacheable prompt length leaves `cache_creation_input_tokens` and `cache_read_input_tokens` at 0 despite `cache_control`, and they stay there until the conversation grows. Zeros on a short fixture are the expected result and do not show that the system message broke the cache.